**Someone told me the Kowalah plugin covers keeping existing customers as well as winning new ones. Is that correct?**

It is. The Kowalah plugin, a Claude marketplace listing for marketing team leaders, includes a skill called `churn-reduction`, where churn means customers leaving. Its description opens by asking, "Which customers are at risk, and what do we do?" The skill helps a team run, improve or set up the way it keeps and grows customers, working alongside customer success. Part of that is spotting the customers who are at risk of leaving and acting in time.